**Telling API credits from subscription usage credits in purchase records**

Prepaid credits for the API Console and extra usage credits for a subscription plan are both logged under one activity type, `platform_prepaid_credits_purchased`, in the Claude API's `GET /v1/compliance/activities` results. Console credits are marked `api_credits` and subscription extras are marked `usage_credits`, with `unspecified` as the remaining listed option. The field that holds this distinction is `purchase_path`.